**Delegated work comes back in a different voice**

Chloe teaches programming and has set Claude Code to respond in the manner she prefers for lessons. When she opens the work of a helper that Claude delegated to, its responses read nothing like that.

Her preference is an output style, and it belongs to the main conversation. A subagent, the assistant Claude hands a task to, runs its own system prompt, so the user's output style doesn't shape its responses. The exception is a fork, the kind of subagent that doesn't start from a fresh context; there the output style does apply. For a custom subagent, the place to describe tone and format is its own system prompt, which Chloe writes in the definition's markdown body or `prompt` field.